The public rollout of account creation has reached users of a 3D-print queue manager, and its developer wants to confirm that a stranger adding the connector gets a working flow.

For sign-up from your connector (signing in with Claude is in beta), this is the test from the listing. It takes a Claude account on a Free, Pro, Max, or Ultra plan that has neither the connector nor an account in the product, and a browser that isn't logged in to the product.

The developer adds the connector from the listing, clicks **Continue with Claude**, and completes the connection. The pages should match those seen on the test page.

If the test fails, the developer asks Anthropic support to turn off the dialog box while fixing the cause. Repeating the test as a new user means removing the connector from Claude, deleting the test account in the product, and logging out.